**Q: Outline of AI Fluency for Scientists? I want to see the structure before starting.**

The Claude Academy course AI Fluency for Scientists (beta) spreads its 40 lessons across six sections, in this order:

1. Lay the groundwork
2. Give AI the context and goals it needs
3. Build good habits for working with AI
4. Learn to work agentically
5. Find the edge of Claude's evolving capabilities
6. Set benchmarks for the progress that matters to you

Each one ends with a stated result. The third gives you seven habits that work with any AI tool, the fifth gives you a more ambitious version of one of your own ideas, and the sixth gives you your own benchmark.